`client.beta.deployment_runs.list` in the Python SDK iterates over deployment runs, the records Claude Managed Agents (beta) writes for each trigger attempt. It filters by `deployment_id`, and `has_error=True` narrows the result to failures. TypeScript names the method `client.beta.deploymentRuns.list`, and the raw HTTP form is `GET /v1/deployment_runs?deployment_id=...&has_error=true`.

```python
# All runs for a deployment
for run in client.beta.deployment_runs.list(deployment_id=deployment.id):
    print(run.created_at, run.session_id or run.error.type)

# Failures only
for run in client.beta.deployment_runs.list(deployment_id=deployment.id, has_error=True):
    print(run.created_at, run.error.type, run.error.message)
```